**Usage tracking with the Usage & Cost Admin API**

On the usage side, the Usage & Cost Admin API reports how many tokens an organization consumes on the Claude API in four categories: uncached input, output, cache creation and cache reads. Usage can be tracked across models, workspaces and API keys. The same data supports analysis of cache efficiency and of server tool usage, for example the number of web search requests. Access requires an Admin API key.